Because logs can be altered or compromised, the systems that collect and serve them need protection no weaker than that given to an organization's most critical systems. Teams should also plan ahead for the case in which this observability infrastructure is breached or can no longer be trusted. The warning closes the observability project in a December 2026 Anthropic article by Cybersecurity Lead Michael Moore, "Seven security projects for defenders to start now."